# Runbook: the gateway stays on `X-Api-Key` while four services upgrade

**Situation.** Services in Java, Go, C# and Ruby are adopting the Anthropic SDK releases for Claude API version `2026-10-21`, which send the key as `Authorization: Bearer <key>`. The shared gateway reads only `X-Api-Key`, so each service supplies that header.

**Java service.** Remove the `apiKey` call and use `putHeader` in its place.

```java
AnthropicClient client = AnthropicOkHttpClient.builder()
    .putHeader("X-Api-Key", apiKey)
    .build();
```

**Go service.** Add the header and delete `Authorization`, because a key in `ANTHROPIC_API_KEY` would otherwise be sent too.

```go
client := anthropic.NewClient(
	option.WithHeader("X-Api-Key", apiKey),
	option.WithHeaderDel("Authorization"),
)
```

Expect `environments.WorkPoller` and `environments.EnvironmentWorker` to skip the hand-set header, since each is handed its own key.

**C# service (SDK v13).** Put the key in `ExtraHeaders`. The two `null` assignments keep credentials in `ANTHROPIC_API_KEY` and `ANTHROPIC_AUTH_TOKEN` off the request.

```csharp
AnthropicClient client = new(
    new ClientOptions
    {
        ApiKey = null,
        AuthToken = null,
        ExtraHeaders = new Dictionary<string, string> { ["X-Api-Key"] = apiKey },
    }
);
```

**Ruby service.** Keep `api_key:` and attach a middleware that relocates the key.

```ruby
send_x_api_key = lambda do |req, nxt|
  next nxt.call(req) unless req.headers["authorization"] == "Bearer #{api_key}"
  nxt.call(req.with(headers: {**req.headers.except("authorization"), "x-api-key" => api_key}))
end

client = Anthropic::Client.new(api_key: api_key, middleware: send_x_api_key)
```

Keep the lambda's opening check, which forwards unchanged any request that lacks the key, for example one redirected to another origin. `Anthropic::AWSClient` has no `middleware:` argument, so with that client pass `request_options: {middleware: send_x_api_key}` on each request.